**Does listing Bundles through the Claude Tag API show all of them? I'm hunting for whatever is blocking my credential's host.**

No. The Claude Tag API (beta, Claude Enterprise organizations only) doesn't list Bundles that Claude Tag manages. That matters for `credential_host_restricted`, the status `400` error raised when a domain entry, called a network rule in the message, blocks one of a credential's hosts or its token endpoint. The entry can be in any Bundle.

Search in this order:

1. List your Bundles through the API and read each one's domain entries for a matching block entry.
2. If nothing matches, look in claude.ai.
3. If the entry isn't in claude.ai either, ask your Anthropic account team.